**Newbie here, running self-hosted Claude Managed Agents on Docker Compose. There's a YAML settings file and also a `.env` file. Which email values go where?**

Exactly one goes in `.env`: the password. `mail.password` is the password for `mail.username`, the name that your server signs in to the SMTP server with, and it can be supplied only through the environment as `CMA_MAIL__PASSWORD`:

```text
CMA_MAIL__PASSWORD='your-password'
```

Keep the single quotes, and write a single quote inside the password as `\'`. The password can't have a backslash at the end or right before a single quote.

Everything else (`mail.host`, `mail.port`, `mail.from`, `mail.recipients`, `mail.username` and `console.url`) goes in the settings file. Kubernetes follows the same split, with the password stored in a Secret, named `cma-server-keys` by default.